**Why the tunnel client restarts with the proxy**

An engineer running a Claude Enterprise MCP tunnel on Docker Compose may notice two linked behaviors: the client (`tunnel-client`) gets restarted together with the proxy (`mcp-proxy`), and on shutdown the client goes down first. Both are intended. They come from the value `mcp-proxy: {condition: service_started, restart: true}`, which the reference `docker-compose.yaml` places in the `tunnel-client` service under the key `depends_on`.